On his first week at a new employer, Kwame, a backend engineer, tries to add the plugin catalogs he relied on in Claude Code at his last job. Each attempt is refused, and he starts to suspect a typo in the addresses.

The full message settles it. After `Marketplace source '<source>' is blocked by enterprise policy`, it says:

```text
No external marketplaces are allowed.
```

That sentence appears when the organization's `strictKnownMarketplaces` allowlist is empty. `strictKnownMarketplaces` is a managed setting, configured by an administrator, that lists the permitted sources for marketplaces, the catalogs Claude Code installs plugins from. With nothing in the list, there is no approved alternative for Kwame to pick. His route is to ask the administrator to allow the marketplace source he needs.